The deployment script for an airline's crew scheduling assistant stops with "400" when it tries to switch on a newly registered Amazon S3 bucket. It prints only the status, so the developer has been changing IAM settings by trial and error.

The response already says what is wrong. The call is the Claude Admin API activate request for External Storage, part of customer-owned storage with Enterprise Frontier Safeguards (beta). When a check on an S3 bucket fails, the 400 error has `error.details.error_code` set to `storage_verification_failed`. Alongside it, `error.details.failed_checks` lists every problem as an object with three fields: `check`, `role`, and `message`.

She changes the script to print those fields for each object, fixes every problem listed, and calls activate again. One check, `already_registered`, has a separate fix of its own.